One Slack guest in a channel can change how Claude Tag behaves toward everyone there, and the effect lasts while the guest remains. A channel shared through Slack Connect or across an Enterprise Grid can be subject to the same guest restrictions without containing any guest at all. The setting responsible in both situations is the guest policy, which the Claude Tag API (in beta and open only to Claude Enterprise organizations) names `guest_policy` (`guestPolicy` in Java and PHP, `GuestPolicy` in C# and Go).